Authentication for Claude in Microsoft Foundry accepts either an API key or a Microsoft Entra ID token. An API key travels in the `api-key` header or the `x-api-key` header, or you provide it to the Anthropic SDK. Whichever method you pick, requests use endpoints in the format `https://{resource}.services.ai.azure.com/anthropic/v1/*`, where `{resource}` is your Foundry resource name. For Claude Mythos models, use Entra ID tokens.